**Troubleshooting `tool.check` hooks in a Claude Code mod**

These entries cover hooks on `tool.check`, the mod event where Claude Code decides whether a tool call may run. The matcher is the object passed to `on` that filters which calls a hook handles.

**The hook never runs.** Look for `isReadOnly: false` in the matcher. The field `e.isReadOnly` is `true` when the tool reports the call as read-only and absent otherwise, not `false`. Remove it from the matcher and test `e.isReadOnly` in the hook body. The matcher only works in the other direction, as in `on('tool.check', { tool: 'Bash', isReadOnly: true }, hook)`. The field requires Claude Code v2.1.304 or later.

**A call approved as read-only did more than read.** The value is the tool's own report. WebFetch and Agent calls report as read-only, yet WebFetch requests a URL and Agent starts a subagent that runs its own tools. Don't approve a call on this field alone.

**The hook returned `allow` and the call wasn't allowed.** In plan mode, for a call that isn't read-only, such as a file edit, a hook can tighten the decision from `next(e)` but can't loosen it. Some permission rules and `PreToolUse` hook decisions also can't be replaced by a hook's `allow`.

**A call the hook should have refused went ahead.** If the hook threw or timed out, the call received the decision it would get without the mod. Add a `.catch` handler that returns `{ decision: 'deny', reason: 'the reason' }`. Also confirm that the refusing path returns its own object, such as `{ decision: 'deny', reason }`, because returning the result of `await next(e)` leaves the decision unchanged.